The Transcript format in Enterprise Frontier Safeguards (beta) is a JSON object that copies one message from a Safety Case, Anthropic's request to investigate messages. Its fields are:

- `id`: the message ID.
- `request` and `response`: the message in Messages API format. `request` includes the `metadata` you sent, which holds `user_id`. `response` can be `null`.
- `request_time`: when Anthropic recorded the message.
- `organization_uuid` and `workspace_uuid`: who sent it.
- `source`: where the message came from.
- `schema_version`: the format's version.

`workspace_uuid` contains the workspace's UUID, not its `wrkspc_` ID, and it is `null` when the message names no workspace.